For a 3D-printing service's order agent, four tools do nearly all the work: quote, check the queue, look up a material and update an order. Another two hundred cover rare cases, and the developer has been commenting them in and out by hand to save tokens.

Tool search on the Claude API removes that chore. Mark the rare tools `defer_loading` and include tool search in the request, and each deferred definition is loaded only when it is needed. In Anthropic's test on an earlier model, this held the run cost flat at every catalog size, at $0.56 with up to 502 tools, while loading all 502 cost $1.02.

The four everyday tools should not be deferred. Keeping the 3 to 5 most used tools loaded lets Claude call them without searching first.